**I need to cut Claude off from our encrypted data temporarily. Disable the key or delete it?**

Disable it, or revoke Anthropic's access to it. Either action moves your customer-managed encryption key (CMEK) from In use to Unavailable, where requests fail; allow up to 1 hour for the change to apply. When you're ready, re-enable the key or restore access, and it returns to In use with access to the protected data.

Two limits come with that recovery. Requests that failed in the meantime aren't retried, and retention periods aren't paused while the key is off. Deletion is the wrong tool for anything temporary, because Anthropic can't recover data once the key is deleted.